**Q: When morning-plant-pulse passes data along or records a sign-off, does it just dump the YAML in chat and use my login name?**

Neither. The morning-plant-pulse skill in the Claude for Manufacturing plugin gives Claude three rules on this, all following the shared file `../../shared/replies.md`. A record handed to another skill is saved and summarised, and it is never pasted into the reply as raw YAML. Memory blocks are written where the plant's memory lives. The name on an approval is asked for, and it is never taken from the account in use.